**Q: Since a 505(b)(2) product builds on an approved drug, the clinical-trial-protocol skill assumes no new pivotal trial is needed, correct?**

That's mistaken. The skill, in Anthropic's anthropics/healthcare repository, says a 505(b)(2) application for a modified approved product typically requires one pivotal trial plus bridging studies. Its examples are BA/BE (bioavailability/bioequivalence) studies, dose-ranging studies, and pharmacokinetics (PK) in a new population. The existing drug does help: the application may leverage safety and efficacy data from the Reference Listed Drug (RLD), though only for some aspects. How much clinical data is needed varies with the change made to the product, according to the skill, so "one pivotal trial" is a typical figure and not a fixed rule.